Claude Fable 5.2 (`claude-fable-5-2`) follows the same Messages API and tool use patterns as Claude Opus 5 (`claude-opus-5`). Several limits and features carry over unchanged in a migration: the 1M token context window, the 128k maximum output tokens, the 512-token minimum for prompt caching, and mid-conversation system messages. The restrictions on prefill and on sampling parameters carry over as well. Other areas do differ, among them disabled thinking and forced tool choice, which Claude Fable 5.2 rejects.

```python
model = "claude-opus-5"  # Before
model = "claude-fable-5-2"  # After
```